**Q: If Anthropic pulls zero data retention from a customer we marked, their API calls will start failing and our error alerts will catch it. Is that enough monitoring?**

No. Anthropic can decline zero data retention (ZDR) for a customer your platform marked, or withdraw it later, and your ZDR workspace might keep serving that customer without any error. Alerts on failed calls could therefore stay silent.

Check `programs.efs.status` on a schedule instead. ZDR status lives there because ZDR shares its mark with Enterprise Frontier Safeguards (EFS). C# and Go name the field `Programs.Efs.Status`. Even this check has gaps, since some refusals don't appear in the status. Whenever Anthropic tells you to stop ZDR for a customer, do so by moving their requests for models under your ZDR terms to 30-day retention.